**Q: What's the scratchpad for in Anthropic's generated prompt templates?**

It implements chain-of-thought reasoning, a prompting practice in which Claude is given time and space to collect its thoughts before answering. Anthropic says this allows more thorough and well-reasoned responses to complex queries. Its May 20, 2024 announcement of the Console prompt generator showed the result of asking for a prompt that recommends products from a customer's previous transactions:

```
In a <scratchpad>, brainstorm 3 different product recommendations you could make to this customer based on their transaction history. For each potential recommendation, provide a brief rationale explaining why you think it would be a good fit for this customer.
```

The instruction has Claude brainstorm 3 candidate recommendations inside the `<scratchpad>`, each with a brief rationale.